# Questions and answers: what reaches the server in a label-only Inference hooks file check

Inference hooks, for Claude Enterprise organizations only, hold selected items until the organization's AI security server returns an allow or deny verdict. File checks are in beta and send a file frame for each covered upload.

**Does the server need the file to judge it?**
No. It can decide from the file's Microsoft Purview sensitivity labels (MIP labels) alone. **Send file content** is off by default, and in that state a file frame contains none of the file's bytes or text.

**Who reads the labels, then?**
Anthropic does. It reads Microsoft Purview Information Protection labels from the bytes of Word, Excel, PowerPoint and PDF files. Whether **Send file content** is on or off makes no difference to that read.

**So the server never sees what the document says?**
That doesn't follow, because the statement above covers file frames only. **Check prompts and tool calls** is on by default, and while it is on, Anthropic also sends prompt frames. A prompt frame can include text extracted from a file that the server allowed.

**Can that text be kept from the server?**
Yes, by turning **Check prompts and tool calls** off.

**What is lost by turning it off?**
The server stops receiving members' prompts, tool calls and text that an app puts in a message. It can't check what it doesn't receive, so all three go unchecked.

**Can every organization do this?**
No. Organizations on a HIPAA-ready Enterprise plan, and a few other organization types, can't use the file settings or turn off **Check prompts and tool calls**. Elsewhere, configuration requires the `organization:manage` permission, held only by the Owner and Primary owner roles.